As an idempotency key, `webhook-id` has the properties an Inference hooks AI security server needs. Each delivery gets its own value, that value matches `request_id` in the JSON body, and Anthropic's retry after a failed connection attempt sends it again unchanged. The server, an HTTPS service that returns allow or deny verdicts for a Claude Enterprise organization, should therefore deduplicate on it. A value it has already seen marks a repeat of the same delivery, not a new request. Inference hooks are available only to Claude Enterprise organizations.